**Approving tool calls by hand in Claude Managed Agents is wearing me out. Is there a setting where the platform judges each call and only asks me about some?**

That is the `auto` permission policy, added to Claude Managed Agents on September 10, 2026. Under `auto`, the server evaluates every agent tool call or MCP tool call and takes one of three actions: it runs the call, denies it, or pauses for your approval. Since pausing is still a possible result, your application needs a way to approve waiting calls.

To see how a given call was handled, read the events. Both `agent.tool_use` and `agent.mcp_tool_use` report how the call was evaluated in an `evaluation` field, which appears alongside `evaluated_permission`.